**Someone asks:** Our coding assistant runs Claude through InvokeModel on Amazon Bedrock. Most turns are small talk, and then a hard bug shows up. I'd love to adjust Claude's effort at that point in the same conversation. What's this called, and what does it take?

**Answer:** The feature is per-message effort, and it's in beta. Inside an InvokeModel request, include a message with `role: "system"` that sets `output_config.effort`, which changes the effort mid-conversation. Two requirements apply together. The request has to carry the `mid-conversation-output-config-2026-07-01` beta, and the model has to be listed for Amazon Bedrock (`bedrock-runtime`) in the availability list for per-message effort. Missing either one can get you a 400 error, `messages.N.output_config: Extra inputs are not permitted`.